**New to this. What happens, step by step, after someone opens a pull request with Code Review enabled, and what will I see?**

Opening the pull request (PR) causes Claude Code's Code Review to dispatch a team of agents. They do three things. They look for bugs in parallel. They verify the bugs they find in order to filter out false positives, meaning reports of problems that aren't real. And they rank the bugs by severity.

What you see arrives on the PR itself in two forms: a single high-signal overview comment, plus in-line comments for specific bugs.